**Claude API replies are too long and too expensive. Do I just lower `max_tokens`?**

Not as your main tool. For long visible responses, start by specifying the output shape and including an example of it in the prompt, so Claude has a concrete target. Then set `max_tokens` as a backstop behind that instruction. Finally, add a stop-sequence sentinel for early exits: a marker string you designate as a stop sequence, so generation ends when Claude emits it. That suits requests where the answer is settled early and further text would only be billed. Output-token hygiene of this kind belongs among the free wins, the levers that lower spend without lowering quality, so it comes before changes to effort or model.